Which edits avoid a wait for Anthropic's approval? On a live Linked billing app in the Claude Platform OAuth beta, a review limits new connections to test users, so the distinction affects sign-ups. Touching redirect URIs, the homepage, the logo, or the name starts one, unless Anthropic invoices your organization for its API usage (invoiced billing). Two kinds of change never start one: the app's permissions and its client authentication.